**Why two orchestrator health fields read `null`**

Two `null` values are expected in the `/healthz` body of an orchestrator running without `--scm-connector-host`. That orchestrator is the optional autoscaler in Claude Code self-hosted environments, a Team and Enterprise public beta. The flag configures the SCM connector, designed to let hosted pre-session flows reach a GitHub Enterprise Server host routable only inside your network. Since the connector isn't available, its flags should stay unset. When it is configured, the body carries an object holding `connected`, `last_connected_at`, `last_error`, `reconnects`, and `requests_forwarded`. That object is `scm_connector`, and its companion field is `scm_connector_connected`.